**Silencing Claude in a single discussion**

Raj, a restaurant group's purchasing manager, asked Claude to compare supplier quotes in a Slack message shared with two chefs. The comparison is done, and the chefs are now debating menu ideas in the replies under his request. Those replies keep reaching Claude, and Raj wants it out of that one discussion only.

In a Claude Tag group DM, a Slack direct message among several people, replies in a thread that started with an `@Claude` mention reach Claude without another mention. The `!mute` command quiets Claude in such a thread. Raj sends this inside the thread:

```text
@Claude !mute
```

`!mute` works on one thread at a time, so a second thread needs its own command. Quieting the whole group DM is a different step: asking Claude at the top level to reply only to mentions and confirming the card that it posts.